**Counting Claude tokens on Amazon Bedrock**

*We run Claude through Amazon Bedrock. What URL and credentials does a token count request need in curl?*

POST to the `bedrock-mantle` host for your region and sign the request with AWS SigV4:

```bash
curl https://bedrock-mantle.$AWS_REGION.api.aws/anthropic/v1/messages/count_tokens \
    -H 'Content-Type: application/json' \
    -H 'anthropic-version: 2026-10-21' \
    --aws-sigv4 "aws:amz:$AWS_REGION:bedrock-mantle" \
    --user "$AWS_ACCESS_KEY_ID:$AWS_SECRET_ACCESS_KEY" \
    -H "x-amz-security-token: $AWS_SESSION_TOKEN" \
    -d '{"messages": [{"content": "Hello, world", "role": "user"}], "model": "anthropic.claude-opus-5-5"}'
```

The `--aws-sigv4` option carries the region and the signing name `bedrock-mantle`. Your access key ID and secret access key go in `--user`, joined by a colon, and the session token goes in the `x-amz-security-token` header. On Amazon Bedrock the path begins with `/anthropic`, and the model ID has the `anthropic.` prefix.